**Restarting an interrupted tau2-bench sweep without paying twice**

An interrupted tau2-bench sweep should not cost money again for work already finished. The rule that makes this possible checks each cell's results file: only a file holding the expected number of simulations marks that cell as "done". On a relaunch, complete cells are skipped and partial ones are run again. Since the Bash tool times out after 10 minutes even in the background, the eval-audit-and-sweep skill from Anthropic's "Picking the Right Model" workshop requires exactly this kind of resumable runner.